Before approving a request for a standalone coding app, IT coordinator Wei Ling checks the hardware list. It shows older Intel Macs, newer Apple Silicon Macs, ordinary Windows desktops, two ARM-based Windows laptops, and one researcher's Ubuntu workstation.

The Claude desktop app, which includes Claude Code, reaches every machine on that list. The macOS download serves both Intel and Apple Silicon. Windows has two downloads, one for x64 and one for ARM64, so the two ARM laptops take the Windows ARM64 build. On Ubuntu or Debian the app is in beta and is installed with apt, so Wei Ling should tell the researcher about the beta status. On each machine, the user then opens Claude, signs in, and clicks the **Code** tab to begin.